`finish(ax, title, subtitle, source)` and `save(fig, stem, formats, dpi)` are two chartkit primitives in the graphing skill of Anthropic's claude-tag-data-viz plugin. `finish` applies the typographic frame: a left-aligned bold title, a muted subtitle and a small provenance caption. `save` writes `stem.png`, `stem.svg`, or both, and returns the paths. With chartkit, the skill's helper kit, imported as `ck`:

```python
ck.finish(ax, title="What the chart shows", subtitle="scope or time range",
          source="source: where the data came from, date")
print(ck.save(fig, "out/report", formats=("png", "svg")))
```